# Four misreadings of HTTP responses during a workflow run

Clients of Claude Managed Agents (beta) often draw the wrong conclusion from a status code while a workflow run is open. A workflow run executes a program that the agent wrote, and its agents work in session threads that the server creates.

**"My tool confirmation got 200, so the tool ran."** A confirmation that arrives too late also returns 200. The code alone says nothing about execution.

**"A 400 on a tool result means that I should retry."** Check the thread first. After the server archives a run's thread, a result for one of its calls has no effect and can be refused with 400. Find the thread in the session's thread list. A `terminated` status means that the result was late, and the correct action is to drop it.

**"Only the bad event in my batch was refused."** One refused event makes the server refuse the full request. A late result bundled with two timely ones takes them down with it, so give every tool result its own request.

**"Archiving the run's thread failed, so my cleanup is broken."** That request returns 400 with `error.details.error_code: "workflow_run_open"` for as long as the run is open, running or idle, unless the server has archived the thread already. Remove the cleanup step. The server archives a run's threads without help.

A `user.message` can also surprise a client with a 400. When the session is `idle` with `requires_action`, a thread is waiting on your client, and the message is refused until those tool calls are answered. Sessions with async tools are the exception and can accept the message while calls are open.